**Our app lets users pick a model from a dropdown while chatting with a Claude Managed Agents session. Can the session follow their choice?**

Not within the same session. Once a Managed Agents session exists, its model configuration is fixed for its lifetime. That includes the `inference_geo` pin, and the configured `system` field is fixed in the same way. To run with a `model`, `system` or `skills` other than the agent's stored values, supply them at creation through the `agent_with_overrides` form. A new dropdown choice therefore means a new session. In Python:

```python
session = client.beta.sessions.create(
    agent={
        "type": "agent_with_overrides",
        "id": agent.id,
        "model": "claude-opus-5-6",
    },
    environment_id=environment_id,
)
```

A `model` override replaces the agent's `model` object in full, so the agent's `effort` and `inference_geo` pin are not carried over.